`/etc/cma-onprem/` and `/run/cma-onprem/` are the container paths used by self-hosted Claude Managed Agents 0.15.0 and earlier. If you added your own Compose files or mounts, an upgrade on Docker Compose requires changing them to `/etc/cma-server/` and `/run/cma-server/` in the new `.env`, `compose.config.yaml`, and Compose files, or the server can't find your files. Within a `volumes:` line, the container path follows the first colon. Don't rename the host path before that colon, or Docker mounts an empty directory.